A company's central team provides a ticketing tool connection to every Claude Code user, and a department's lower-ranked policy provides a wiki connection plus its own version of the ticketing one under the same name. Each policy also sets different environment variables. The department's administrator wants to know what developers will end up with.

These connections are MCP servers, provided through `managedMcpServers`. Under the managed setting `managedSourcesBehavior: "merge"` (Claude Code v2.1.242 or later), Claude Code combines the server names from every source. When two sources set the same name, the higher source's whole entry applies. Developers get the wiki server and the central team's ticketing server. The department's version would need a different name to appear.

The `env` key merges per variable across admin sources, and it does so under both `"first-wins"` (the default) and `"merge"`.